To show how one agent can take on a relatively complex task with several tools, Anthropic sketches an imagined deployment in which a research agent is linked to content repositories, business tools and development environments. The connection to those systems is made through the Model Context Protocol, abbreviated MCP. This illustration of a single-agent system appears in the common architecture patterns chapter of the guide "Building Effective AI Agents."